**From requirements to features: a release-notes agent on Claude Managed Agents**

A product manager wrote five requirements for an agent that drafts release notes. Each one maps to a feature of Claude Managed Agents.

| Requirement | Feature |
| --- | --- |
| "Drafts appear every Friday without anyone starting the job." | Scheduled deployment |
| "Our publishing system hears when a run changes state." | Webhook |
| "Every draft meets the style rules." | Outcome |
| "Every run uses one versioned setup." | Agent configuration |
| "The agent's accumulated notes get reorganized." | Dreams |

The Friday requirement is met by putting the agent on a cron schedule. A scheduled deployment does this, and the agent then begins its sessions unprompted. For the second requirement, a webhook notifies an HTTPS endpoint of events in Managed Agents resources, including a session's change of status.

Style rules become the rubric of an outcome, whose other part is the result that the session is aiming for. Grading is handled by a separate grader, which measures the agent's work against the rubric until the target is reached.

For a consistent setup, the agent configuration bundles the model, system prompt, tools, MCP servers and skills into one reusable, versioned definition. The manager can try the agent in the Claude Console's agent builder, a visual interface for creating, configuring and testing agents.

The final requirement concerns the memory store, the text documents in which the agent keeps information between sessions. A Dreams job takes that store and past session transcripts as its inputs. Its product is a new memory store with the content reorganized.